**Extending an scVI reference when the query is large**

A large query dataset can justify retraining on reference and query cells together. The trade-off is that the reference is not preserved exactly, although results may be better. The merged object `adata_combined` is registered with its `counts` layer and `dataset` batch labels, and a fresh model with `n_latent=30` is trained with `max_epochs=200`:

```python
scvi.model.SCVI.setup_anndata(adata_combined, layer="counts", batch_key="dataset")
new_model = scvi.model.SCVI(adata_combined, n_latent=30)
new_model.train(max_epochs=200)
```

This is Option B of model surgery in the guide to scArches (single-cell architecture surgery) within the scvi-tools skill of Anthropic's bio-research plugin.